**One of our MCP tools needs three scopes, depending on its arguments. We return the first missing one, let the client retry, then return the next. Any problem with that?**

Yes. The Model Context Protocol (MCP) authorization specification (version 2026-07-28) says servers SHOULD put every scope that the current operation requires into one challenge, the 403 reply whose `WWW-Authenticate` header carries `error="insufficient_scope"`. Reporting one missing scope per retry makes the client go through several authorization round-trips for a single operation, which worsens the user experience.

The dependence on arguments is fine. You may work out the required scopes dynamically from the request's arguments and context. Once you know them, emit them together in the `scope` parameter.